Gustavo, who builds tools for a winery cooperative, wants Claude to tell him which retrieved growing-guide passages best answer a member's question. His Python code has a list of dictionaries with `id` and `content` keys, and he needs to get each label and its text into the prompt.

For LLM-based re-ranking, where Claude reorders search results by relevance, the example `reranker_fn` in the Claude Academy course "Claude with Amazon Bedrock" wraps each document in tags and joins the documents with newlines:

```python
joined_docs = "\n".join([
    f"<document><document_id>{doc['id']}</document_id>"
    f"<document_content>{doc['content']}</document_content></document>"
    for doc in docs
])

prompt = f"""You are about to be given a set of documents...
{query_text}
{joined_docs}
"""
```

The joined text goes into the prompt together with `query_text`, the user's question. The prompt's opening line is abbreviated here. Because each passage carries its ID, Gustavo can ask Claude to return only IDs.